**Availability sheet: Claude Managed Agents by platform, model and starting point**

*Release status.* Claude Managed Agents is a beta feature, identified by the beta header `managed-agents-2026-04-01`.

*Platforms.*

| Platform | Status | Remark |
| --- | --- | --- |
| Claude API | beta | |
| Amazon Bedrock | beta | Parts of the general migration steps do not apply as written |
| Claude Platform on AWS | beta | |
| Claude Models on Google Cloud (Anthropic managed) | beta | |

Amazon Bedrock and Claude Platform on AWS are listed as separate platforms. Bedrock users should consult the Claude Managed Agents for Amazon Bedrock guide before migrating.

*Models.* Twenty model IDs in five families are supported. Opus has seven: `claude-opus-4-5-20251101`, `claude-opus-4-6`, `claude-opus-4-7`, `claude-opus-4-8`, `claude-opus-5`, `claude-opus-5-5` and `claude-opus-5-6`. Sonnet has four: `claude-sonnet-4-6`, `claude-sonnet-5`, `claude-sonnet-5-5` and `claude-sonnet-5-6`. Haiku has two: `claude-haiku-4-5-20251001` and `claude-haiku-5-5`. Fable has three: `claude-fable-5`, `claude-fable-5-1` and `claude-fable-5-2`. Mythos has four: `claude-mythos-preview`, `claude-mythos-5`, `claude-mythos-5-1` and `claude-mythos-5-2`.

*Agents that can migrate.* An agent written as a custom loop over the Messages API can move to Managed Agents, and so can one built with the Claude Agent SDK.

*Reading the sheet.* A Claude Agent SDK project on `claude-fable-5-1` has both a valid starting point and a listed model. The same holds for a custom Messages API loop on `claude-haiku-5-5`. If either team deploys on Amazon Bedrock, it cannot assume that every general migration step works unchanged.